A developer whose custom tool is slow may not want Claude to sit idle until the tool returns. On the Claude Messages API, the application can acknowledge the call at once, let Claude proceed, and pass along the actual outcome whenever it becomes ready. Splitting one call into a quick answer and a delayed result in this way is what the feature called async tools provides.